**Tracking AI usage, running surveys and managing dashboards from Claude Code**

To track AI usage in PostHog from Claude Code, a user has the slash command `/posthog:llm-analytics`. Working with user surveys calls for `/posthog:surveys`, and administering dashboards calls for `/posthog:dashboards`. All three belong to a set of 12 slash commands, which also covers flags, insights, experiments and errors, included in the PostHog plugin from the Claude plugin marketplace.